Timing decides whether a stored async tool conversation is ready to go back to the Claude Messages API. The moment to persist `messages` is directly after the running background calls have been ended, whether the loop finished or failed. By then the history holds the final results that were never sent and a `failed` result for each stopped call. No request carries them at that point, and Anthropic's Python tutorial program simply discards the history on exit. The code that writes them is the loop's cleanup step, `end_running_calls()` in that tutorial.